A travel planning assistant records each traveler's seat and hotel preferences in a memory store during a conversation. To stay tidy, the app deletes the session the moment the user closes the chat. Testers report that the last few preferences are sometimes forgotten.

The immediate delete is a likely cause. In self-hosted Claude Managed Agents, deleting a session loses any changes to memory stores that its sandbox hasn't saved. If the agent noted a preference for aisle seats just before the chat closed and the sandbox hadn't yet saved it, that change goes away with the session.

Archiving the session first gives the sandbox time to save those changes. The app's cleanup should become two steps: archive when the chat closes, and delete afterward. On Docker Compose, archiving also leads to removal of the session's `/workspace` volume within about 1 hour, so any files worth keeping should be moved out beforehand.